**`vsock` in a Firecracker agent VM**

`vsock` (virtual sockets) is the channel through which a Claude Code or Agent SDK agent communicates when it is isolated in a Firecracker microVM. In this approach the agent's VM has no external network interface. All of its traffic routes through vsock to a proxy running on the host. Before forwarding a request, that proxy enforces allowlists and injects credentials.